An organization checking which standards stand behind Claude for Work or the Anthropic API will find four entries. SOC 2 appears with both Type I and Type II. Two ISO entries follow different subjects: information security management falls under ISO 27001:2022, and AI management systems fall under ISO/IEC 42001:2023. The remaining entry is a HIPAA-ready configuration with a BAA available. Together these four make up the compliance credentials that Anthropic names for its commercial products.